Sentry's initial integration with Claude Managed Agents was shipped by a single engineer in weeks instead of months, according to Anthropic's case study on the software monitoring company. Indragie Karunaratne, Sentry's Senior Director of Engineering, AI/ML, pointed to a lasting benefit as well: "Managed Agents not only allowed us to build the initial integration in weeks instead of months, but has also eliminated the ongoing operational overhead of maintaining bespoke agent infrastructure."